**Q: I've been pairing Claude Code's request body and response body telemetry events by timestamp. Is there a proper key?**

On Claude Code v2.1.274 or later there is. The `claude_code.api_response_body` OpenTelemetry event, logged when `OTEL_LOG_RAW_API_BODIES` is set, includes three identifiers:

* `request_body_id` has the same value as on the `api_request_body` event that the response answers, so it is your join key.
* `message.id` is the message ID the API assigned, the `id` field of the response body.
* `message.uuid` is the UUID of the response's final transcript entry.

Used together, `message.uuid` and `request_body_id` take you from a transcript message to the request and response bodies behind it. All three attributes need v2.1.274 or later.